An integrations consultant, Mei, has been handed the HTTP address of a customer's MCP server. Nobody can tell her whether it has adopted the 2026-07-28 revision of the Model Context Protocol. She wants to connect either way and use the newer protocol if the server speaks it.

The MCP Inspector's `auto` protocol era fits. The protocol era is a per-server setting, `protocolEra`, that controls how the Inspector connects. With `auto`, the Inspector first probes `server/discover`. On any outcome that is not modern, it falls back to `initialize`, the legacy way to connect.

Mei selects `auto` under **Server Settings** in the web client, or passes `--protocol-era auto` to the CLI or TUI for one run. She has to choose it deliberately, because the default is `legacy`. The probe adds traffic to the recorded transcript, and it stalls against silent legacy stdio servers.